Developers who use strict mode in the Claude API may wonder whether loading tools dynamically breaks grammar caching. For Claude 5.5 and earlier models it does not. Every tool in the request's list feeds into the grammar, including those held back for later discovery through tool search. Which tools are marked with `defer_loading` makes no difference to how that grammar is constructed.